**Deny Connector Request with curl**

The Deny Connector Request endpoint of the Claude API denies every member waiting on one directory connector. In curl it is a `POST` with a version header, the required beta header and a bearer token:

```bash
curl https://api.anthropic.com/v1/organizations/connector_requests/$DIRECTORY_CONNECTOR_ID/deny \
    -X POST \
    -H 'anthropic-version: 2026-10-21' \
    -H 'anthropic-beta: ce-connectors-2026-09-16' \
    -H "Authorization: Bearer $ANTHROPIC_API_KEY"
```

`$DIRECTORY_CONNECTOR_ID` is the connector's directory listing ID, prefixed `mcpd_`. `$ANTHROPIC_API_KEY` is an Admin API key with the `write:connector_requests` scope. The Connectors API is a beta for Claude Enterprise organizations only, not Claude Platform (Claude Console) organizations or those with HIPAA readiness enabled.